**Q: Why should I care how big a context window is? My chatbot has long conversations and sometimes gets lengthy prompts.**

Both of those cases depend on it. The context window is the amount of text a language model can reference when generating new text, and its size affects what the model can cope with. A larger window lets the model process and respond to prompts that are longer and more complex. A smaller window might limit the model in two ways: it may struggle to handle long prompts, and it may have trouble staying coherent over an extended conversation. This applies to language models in general, Claude included, so window size is directly relevant to a chatbot with your usage pattern.